**Giving one Claude Code mod test its own settings**

A tooling lead reviews a teammate's tests for a Claude Code mod, plugin code whose hooks handle Claude Code's events. One test needs longer than the rest, and another needs a non-default setting, so the teammate has been editing the mod's manifest by hand before each run.

The `test()` function in `claude-code/testing` handles both needs per test. It accepts an object between the test's name and its body, in the shape `test(name, { timeoutMs, options }, body)`:

```typescript
test('slow run', { timeoutMs: 10000, options: { greeting: 'yo' } }, async ($, on) => {
  // fire events and check results
})
```

`timeoutMs` is the timeout in milliseconds, and `options` holds the mod's `userConfig` values, the configuration that its manifest declares. The same object also takes a `plugins` array, used when testing a policy mod.